Scrolling through editor autocomplete, a Python developer at an e-scooter rental company cannot find where the calls for configuring Claude in Slack are kept.

They belong to the Claude Tag API, a beta for Claude Enterprise organizations that manages Claude Tag, Claude as a Slack teammate. In the Python SDK, the methods sit under `client.beta.organization.claude_tag` on an `anthropic.Anthropic()` client. `slack_workspaces.list()` lists connected workspaces, and `slack_channels.create(...)` sets up a channel.

```python
import anthropic

client = anthropic.Anthropic()

workspaces = client.beta.organization.claude_tag.slack_workspaces.list()

for workspace in workspaces:
    print(f"{workspace.id}: {workspace.slack.workspace_id}")
```

This code reads the key from the `ANTHROPIC_API_KEY` environment variable. The value must be an Enterprise Admin API key with the `read:claude_tag` scope, plus `write:claude_tag` for channel setup. The SDK sends the `experimental-claude-tag-2026-10-21` beta header automatically.